Aisha is building a small dashboard that shows what each shell command in her Claude Code session modified. After a bulk rename across dozens of files, her dashboard displays only five and she suspects a bug.

She is reading the display field. In `tool_response.bashEditDiff`, which a `PostToolUse` hook receives when Claude Code (v2.1.269 or later) records a Bash command's changes in a Git repository, `files` holds diffs of up to 5 changed files. Each entry looks like `{"filePath": "/path/to/src/app.ts", "hunks": [...]}`, with `created` or `deleted` set to `true` for a file added or removed. `moreFiles` counts changed files that have no diff in `files`.

For the wider picture she wants `changedFiles`: absolute paths, at most 200, present whenever `files` holds a diff or `moreFiles` is above zero. The data is best effort, in public beta, and meant for review.